Because the space of combinations over N configuration options is exponential, an analysis of their interactions needs a bound. One rule supplies it: examine a combination only if the code connects its options, keep the connecting code on record for every link, and consider three options together only after studying a pair has revealed a third option term in that same guard condition. Blindly enumerating triples is ruled out. Claude follows this rule in step 3, "Bound the analysis", of the configuration interaction audit in the Claude Security plugin.